How much of the budget has a Claude eval hill-climb consumed so far? The `/claude-api hillclimb` loop answers from its recorded files and never from a running counter. Calls that failed still cost money, so adding up per-case results alone would understate the figure. The billed `usage` of failed attempts is taken from the `errors.jsonl` sidecar of each variant and added to `sum(cost_usd)` across all the per-case `vN/results.jsonl` files. The combined amount is the run's cumulative spend.